# Keyboard focus in a Claude Code mod

A mod is a Claude Code plugin whose code can draw its own interface, such as a pane (a sidebar in a wide fullscreen terminal, or a framed region above the prompt otherwise) or the band above the prompt. When the user presses a key, Claude Code works out which of the mod's controls the key belongs to and runs that control's callback. This routing depends on keyboard focus: it happens only while the mod's pane or band holds the focus. Two things work without it, a digit hotkey on the band and an `action` binding.

A pane gains focus in three ways. The mod opens it with `focus: true` from a command or a press, the user presses Ctrl+X then Tab, or the user clicks it, which in the terminal requires fullscreen rendering. The `focus: true` request is honored only when the prompt is empty and nothing else has keyboard focus, so a pane that appears mid-sentence leaves the user's keystrokes where they were going.

Once focused, Tab steps to the next control. Enter acts on the focused control: it presses a `Button`, submits an `Input`, or picks in a `Select`. A hotkey presses its button, unless an `Input` is focused, in which case each printable key is typed into the field.

Up and Down change meaning with the drawing's height. They move between controls when everything fits and scroll when there are more rows than can be shown. Page Up, Page Down, Home, and End scroll such overflow too. Inside a terminal `Input`, Up and Down walk the field's rows and leave for the neighboring control from the first or last row.

Esc hands focus back to the prompt, and closes the pane as well if `closeOnEscape: true` is set. Ctrl+X then X closes the pane even from inside a field.